**I match my managed identity's client ID on `azp` in an Anthropic federation rule. The ID is definitely correct, yet the rule never passes. Doesn't every Entra token have `azp`?**

No. A Microsoft Entra v1.0 token puts the calling identity's client ID in `appid` instead of `azp`, and no token carries both claims. In Workload Identity Federation for the Claude API, a federation rule that matches on a claim missing from the token cannot pass, so an `azp` match always fails against a v1.0 token, whatever the value. Decode the token and look at `ver`. If it is `1.0`, match the client ID on `appid`, or match `oid` against the managed identity's full object ID.